# Decision Guide: Which Auto Mode Denial Is This?

Auto mode in Claude Code approves actions automatically after a classifier reviews them. Several denials mean that the review was missing or didn't cover the action, and each calls for a different response. Start by getting the exact wording: in an interactive session, press `Ctrl+O` and read the denial in the transcript viewer.

| Wording in the denial | What it means | Your move |
| :- | :- | :- |
| `gave no verdict`, possibly with a category such as `(timed out)` | Server-side classifier review gave Claude Code no usable verdict. The category appears only when Claude Code can determine one. | Send another message to have Claude try again, or leave auto mode and approve actions yourself. |
| `gave no verdict (the conversation is too long for the check)` | The conversation is too long for the server's check. | Run `/compact`. More messages alone earn the same denial. Re-enable auto-compact if you switched it off. |
| `was not reviewed and did not run` | Conversation length kept the classifier from checking the action, so it never ran. | Nothing, as long as the compaction Claude Code attempts before the next request succeeds. Claude can then reissue the action. |
| `a hook changed this call's input after auto mode reviewed it` | A hook or mod altered the input after the server's review, so the review doesn't cover what would run. | Answer a permission prompt if one opens. Act further only if Claude replies that auto mode couldn't check the call. |

The hook denial is not a finding that the action is unsafe. It can also affect later calls in the same Claude response, which can be denied with this reason:

```text
another call in this response was changed after auto mode reviewed it, or could not be confirmed unchanged
```